**Moving from briefing to action**

Once a morning briefing shows that a thread needs your answer, Claude can write a draft for you. It uses what it knows about the topic: the history of that thread, the tasks connected to it, and what you are currently prioritizing. You might ask it to confirm a vendor contract is going ahead while flagging a budget dependency. This drafting is a follow-up request in Cowork, Claude's workspace for connected tools.